Suppose a tool's description or input schema needs updating halfway through a Claude API conversation. Appending a system message with the new full definition under the same name swaps the tool from that point forward. If retry logic sends the very same definition again, the duplicate has no effect. The same mechanism also introduces tools that the conversation has never seen. The block that does this is a `tool_addition` carrying its definition by value, available in beta with the `inline-tools-2026-09-15` header.